# Briefing: What lead-triage Checks Before It Scores and Before It Schedules

**Subject.** lead-triage is a skill in Anthropic's Small Business plugin, published in the anthropics/knowledge-work-plugins GitHub repository. A gotchas reference file in the skill lists four mistakes to avoid: misreading an ambiguous "pipeline" request, letting stale engagement data inflate scores, putting existing customers on the lead list, and suggesting meeting times that clash with existing events. This briefing covers the first and the last of these.

**Before scoring.** A bare mention of "pipeline" can mean two things. An owner who asks "how's my pipeline?" may want deal-stage totals, not a scored list of leads to call. The file's bad example has Claude running full scoring and returning a 12-lead ranked list. The skill instead directs Claude to ask a question first:

```
User: "how's my pipeline?"
Claude: "Quick pipeline overview (deal stages + total value) or prioritized
         call list for today?"
```

**Before scheduling.** Offering a time when the owner is already booked erodes trust immediately, according to the skill. Its bad example is a proposal of "Tuesday 2–2:30 PM" made without checking Calendar, when the owner already has a client call in that slot. The instructions for Claude are:

- Fetch Calendar for the next two business days before proposing any slot.
- Offer only windows that have no existing events, with a buffer of ±15 minutes.
- When no free window exists, say so and offer to look further out.